A network engineer at a university runs an internal sign-in point for staff who use Claude Code, Anthropic's coding agent. The campus network uses public addresses that the university owns, and he wants staff to be able to log in there.

Claude Code 2.1.268 added the `gatewayInternalNetworks` managed setting for this case. It lets administrators allow `/login` to a Claude apps gateway on their organization's own public IPv4 block.

The same release added two gateway warnings he may see. One appears at startup when `access_control.allow_cidrs` is empty. The other is shown once, the first time a request arrives from a public address. If the startup warning appears, he knows `access_control.allow_cidrs` has no entries, and he uses `gatewayInternalNetworks` to permit `/login` on the university's block.